**When would someone pick a bearer token over normal AWS credentials for Claude on Amazon Bedrock?** *I'm new here, and my onboarding notes mention both.*

Both authenticate you to Bedrock, and a bearer token stands in for the AWS credentials. The typical fit is a corporate environment in which a team needs to call Claude on Bedrock but doesn't want to manage AWS credentials, IAM roles (AWS's identity and access roles) or account-level permissions. Supplying the token is simple: set the `AWS_BEARER_TOKEN_BEDROCK` environment variable, which the Anthropic SDK reads when it resolves credentials from the environment, or pass the token straight to an SDK client in code.